**When is it right to switch dynamic workflows off? I'm configuring a few `multiagent_20261001` agents in Claude Managed Agents (beta) and can't tell which ones should have them.**

Three cases call for off: the agent has been ruled out from using workflows, its cost needs to stay low, or it is a simple agent. Cost matters here because every agent in a workflow run uses tokens. The setting is:

```
workflows: {"type": "disabled"}
```

You have to set this yourself, since `multiagent_20261001` enables workflows when you create the agent or switch it to this type without the field. `workflows: null` is no substitute, as it leaves or turns them on. Workflow runs suit work with many pieces, such as hundreds of documents, so keep them for agents with that kind of job.